In the migration notes for a subtitle-translation service, a cheaper Claude setting is crossed out with the word "failed". Since then the developer has cleaned up the prompt substantially, guided by transcripts of real runs, and he wonders whether the crossed-out line still counts.

It has expired. In a cost-reduction search, a cell is one combination of model and effort level, and the verdict on a cheaper cell holds only until the prompt changes, because cleanup can make a failing cell viable. In one measured migration, the mid tier's low-effort cell went from 0.64 under the dated prompt to 0.98 after transcript-driven cleanup on the frozen model. That rescue came from a round-3 cleanup, and whether a lighter mechanical audit does the same is untested. He should re-probe one cheaper cell on his own eval.